**How an MCP client signals machine-to-machine authentication support**

To signal that it supports the OAuth 2.0 client credentials flow, a Model Context Protocol (MCP) client must add an entry to its per-request capabilities. The entry sits inside `params._meta` of the JSON-RPC request, and its value is an empty object:

```jsonc
"_meta": {
  "io.modelcontextprotocol/clientCapabilities": {
    "extensions": {
      "io.modelcontextprotocol/oauth-client-credentials": {},
    },
  },
},
```

The innermost key, `io.modelcontextprotocol/oauth-client-credentials`, names the OAuth Client Credentials extension.